**Which Claude models accept an effort change inside `messages`?**

On the Claude API, a system message carrying `output_config.effort` is accepted by `claude-haiku-5-5`, `claude-sonnet-5-5`, `claude-sonnet-5-6`, `claude-opus-5`, `claude-opus-5-5`, `claude-opus-5-6`, `claude-mythos-5-1`, `claude-mythos-5-2`, `claude-fable-5-1` and `claude-fable-5-2`. The Fable line has a gap worth noting: versions 5.1 and 5.2 qualify, but Claude Fable 5 lacks the capability. The model set can be smaller on other platforms, such as Amazon Bedrock. What these ten models share is support for per-message effort, which is in beta.